**What happens to a plugin's persistent data on uninstall**

A Claude Code plugin's persistent data directory is deleted by default when you uninstall the last installation of that plugin that remains. This is worth checking when you review what an uninstall removed and what it left behind. The deletion has exceptions, and one of them is under your control: run `claude plugin uninstall` with the `--keep-data` option to leave the directory in place.